Once an organization has finished the Setup and Configuration steps in the Claude Enterprise Administrator Guide, adoption usually grows in stages. A small group of champions validates the configuration first. Their proof points are then turned into department-level adoption, and finally the remaining departments are reached while the program settles into an operating rhythm. How fast this moves should be fitted to the organization. Claude Academy's rollout playbook names these stages Pilot, Expansion, and Scale and Monitor, numbered Phase 1 through Phase 3.